**Identical content is required for a Claude prompt cache to be used**

Claude's prompt cache, which stores processing work from an earlier API request, serves a follow-up request only when the content up to and including the cache breakpoint is identical. The breakpoint is the block marked with `cache_control`. Close matches do not count. A change as small as adding the word "please" to that content invalidates the cache, and Claude then has to reprocess everything.